**We're on Ubuntu with `bubblewrap` and `socat` both installed, yet shell commands in Claude Desktop Code sessions keep failing. Someone mentioned an AppArmor profile. Does that fix it for good?**

That depends on your release. From Ubuntu 24.04 onward, AppArmor can block the sandbox despite both packages being installed, and shell commands then either fail or run unsandboxed.

On Ubuntu 24.04, adding an AppArmor profile for bubblewrap allows the sandbox. On Ubuntu 26.04 the fix may not last: Ubuntu ships its own AppArmor profile for bubblewrap, and it can take the place of the one you added after any reboot or AppArmor reload. When that happens, shell commands start failing again.